Adding system-level context partway through a Claude Managed Agents session (beta, Claude API) does not require replacing the top-level system prompt. On models that accept mid-conversation system messages, and only on those, a client can append privileged context as a `role: "system"` turn that holds for the accompanying turn and every later one. The mechanism is a system message event, `BetaManagedAgentsSystemMessageEventParams`, sent through `POST /v1/sessions/{session_id}/events`.